Strict tools are tools whose definitions set `strict: true`, which brings them under Claude's structured outputs feature. On Claude Mythos Preview and on models with version 5.5 or lower, one request can hold no more than 20 of them. The count looks only at that setting: tools without `strict: true` can travel in the same request and are left out of the tally. A request with 20 strict tools and 5 non-strict tools therefore sits exactly at this limit.